A developer at an online bookshop had queued thousands of blurb-writing requests to Claude from a Ruby script, and the job had finished. Guessing at the method name, she wrote `client.messages.batches.results(batch.id)` to collect the output, and the call did not work.

The job she submitted is a Message Batch: a group of Claude API message requests sent together and collected later. The Claude API Ruby SDK has no `batches.results` method. Its reader for batch output is `results_streaming`, which takes the batch ID and is iterated with `each`:

```ruby
client.messages.batches.results_streaming(batch.id).each do |entry|
  puts "[#{entry.custom_id}] #{entry.result.type}"
end
```

Each `entry` carries the `custom_id` she gave the request and a `result` describing its outcome. Swapping `results` for `results_streaming` is the change her script needs.